**Does an API error on the first Claude request trigger a fallback model?**

No. An error on the initial request is returned as it normally would be, because only a response with `stop_reason: "refusal"` leads to a retry, and any refusal category counts. The call must also be a beta-namespace Create a Message call; streaming and non-streaming both qualify, while other calls are left untouched. These limits define the Claude SDKs' client-side refusal fallback middleware, which is in beta.